**Which level a BigQuery query job setting belongs at**

Placing a setting in the body of an asynchronous BigQuery query job means choosing between two levels. The outer `configuration` object takes `jobTimeoutMs`, `labels` and `dryRun`. One level deeper go the SQL text in `query`, the options `useLegacySql`, `priority`, `allowLargeResults` and `maximumBytesBilled`, the parameter fields `parameterMode` and `queryParameters`, and `destinationTable`, `defaultDataset`, `createDisposition` and `writeDisposition`. The bigquery-api skill in claude-tag-plugins calls this inner object `configuration.query`, sent with `jobs.insert`.

```json
{
  "configuration": {
    "query": {
      "query": "SELECT ...",
      "destinationTable": {"projectId": "p", "datasetId": "d", "tableId": "t"},
      "defaultDataset": {"projectId": "p", "datasetId": "d"}
    },
    "jobTimeoutMs": "600000"
  }
}
```